Claude Tag works in a Slack thread during an incident, and according to Anthropic's description of the "Claude Tag on-call" webinar, three kinds of output come out of that thread: handoffs, incident summaries and postmortem drafts. How this happens was one of the topics listed for the webinar. Claude Tag is Claude in Slack as a teammate, with every action approved by people.